**Q: Did anyone at Quora comment on Anthropic's web search tool? I use Claude through Poe and was curious.**

Spencer Chan, Head of Poe Product at Quora, was quoted in Anthropic's May 7, 2025 announcement of web search on the Anthropic API. The announcement said Quora was bringing web search to Poe, its AI platform. Chan's statement was: "Anthropic's web search tool is a welcome addition to the Poe platform. It is cost effective and delivers search results with impressive speed, which will benefit people who need access to real-time information while using Claude models on Poe." The assessments of cost and speed are Chan's.